**Async tools and limit values**

Async tools, a beta feature of Claude Managed Agents, leave the value of every limit unchanged with a single exception: the time limit for a call that becomes an MCP Task. For scripts, the counting period matters. The limits on a script's output and on the results of its calls count over the whole life of the script.